**Code review: release 1.1.0 of a Claude plugin**

This review covers `expense-reports`, a plugin (a folder that bundles skills and an MCP connector) already released for claude.ai, Cowork, and Claude Code. Four changes need rework.

**The rename in `.claude-plugin/plugin.json`.** The change replaces `"name": "expense-reports"` with `"name": "Spend Manager"`. Revert it. The `name` is the plugin's permanent identity, used to install it and refer to it, and it must not change after release. It should also be lowercase words joined by hyphens. Put the new label in `displayName`.

**The API key added to `.mcp.json`.** Remove it. Every person who installs the plugin receives its files, so no secret can go there. The file at the plugin root references the remote server by URL:

```json
{
  "mcpServers": {
    "expenses": {
      "type": "http",
      "url": "https://mcp.example.com/mcp"
    }
  }
}
```

**The new top-level `bin/` directory.** With this directory present, claude.ai and Cowork won't install the plugin at all. Both apps are targets for this plugin, so the directory has to go.

**The frontmatter in `skills/file-expense/SKILL.md`.** The proposed line summarizes the file:

```markdown
description: Four steps covering the create_report tool.
```

Claude decides when to load a skill from its `description`, so the line should state the situations a user would be in:

```markdown
description: File an expense report. Use when the user mentions a receipt, reimbursement, or expense, or asks to submit spending for approval.
```

The steps below the frontmatter are fine, because they name the connector's tools, such as `create_report`.